When a user asks to design a page, a feature, a flow or a slide deck, the Superdesign plugin in the Claude marketplace has a skill whose description says to use it for requests like these. That skill handles new designs and redesigns of frontend UI, presentations and graphics on the Superdesign canvas, and by its own description it offers a choice of leading AI models. The skill is named `superdesign`.